# Code review: systemd settings for Claude Code's self-hosted Agent Proxy

The change under review moves the proxy behind a TLS terminator on the same VM, adds a request hook whose timeout is 20 seconds, and names a corporate egress proxy.

```ini
[Service]
Environment=SELF_HOSTED_AGENT_PROXY_TLS_TERMINATED_IN_FRONT=true
Environment=SELF_HOSTED_AGENT_PROXY_LISTEN_ADDR=:8080
Environment=SELF_HOSTED_AGENT_PROXY_TLS_CERT_FILE=/etc/agent-proxy/tls.crt
Environment=SELF_HOSTED_AGENT_PROXY_TLS_KEY_FILE=/etc/agent-proxy/tls.key
Environment=SELF_HOSTED_AGENT_PROXY_HOOKS_DIR=/etc/agent-proxy/hooks
Environment=HTTPS_PROXY=http://egress.example.com:3128
TimeoutStopSec=30
```

**Blocking: the two TLS file lines.** With TLS terminated in front, the proxy has no certificate or key, and it refuses to start while these variables are in the unit. Remove both.

**Blocking: the listen address.** The terminator forwards to this listener in plain HTTP, and that traffic includes runner and session credentials, even the secret a runner starts with. Both processes share a machine, so use `127.0.0.1:8080`. A private network that only the terminator can reach is the other acceptable choice.

**Change: the stop timeout.** After `SIGTERM`, `SIGINT`, or `SIGHUP`, the proxy normally gives in-flight requests up to 15 seconds and exits within about 25. With a request hook, it waits up to the hook's timeout plus 5 seconds when that is longer, which is 25 seconds here. Raise `TimeoutStopSec` to the hook's timeout plus 15 seconds, so 35.

**Note: `HTTPS_PROXY` covers only part of the traffic.** The proxy honors it and `NO_PROXY` for relayed GitHub traffic and for its own HTTPS calls to the Anthropic API, to AWS, and to Google Cloud for its cloud identity and Secret Manager. Forwarded traffic ignores both variables, including Anthropic API calls from runners and sessions. OAuth 2.0 token requests also go direct, as do token requests with a Google Cloud service account key from a secret reference. Confirm that the VM has a direct route to the Anthropic API and to the hosts that sessions call.